**Shutting out fields that a tool schema doesn't name**

A tool's input in the Messages API can be limited to exactly the properties that its `input_schema` lists, with unnamed fields disallowed. The setting that expresses this is `"additionalProperties": false`. It is mandatory for any tool marked `"strict": true`: strict tool use, which constrains Claude's tool input to the schema, needs it on every object that the schema defines, so placing it on only some of them is not enough.

```json
"input_schema": {
  "type": "object",
  "properties": {"revision": {"type": "integer"}},
  "required": ["revision"],
  "additionalProperties": false
}
```